A language-tutoring app needs its agent to remember each learner's weak verbs between lessons. The team ran the agent on Anthropic's cloud, then moved it onto their own servers, and now wonders whether the session-creation code must be rewritten.

It can stay as it is. In Claude Managed Agents (beta on the Claude API), a memory store holds memories as files that outlast a single session. A session on a self-hosted environment attaches memory stores exactly as a cloud session does: list them in `resources` when creating the session. In the C# and Go SDKs the field is spelled `Resources`.

One limit shapes the design. A session accepts up to 8 memory stores, so a plan that attaches a separate store for each of twelve grammar topics has to be consolidated into eight or fewer.